`alias` on a `provider "anthropic"` block lets one Terraform configuration work as several Claude API identities. Each extra identity gets its own aliased block. A resource chooses a block with the `provider` argument, and a module chooses with `providers`. Here a module runs under the profile from `ant auth login --profile research`:

```hcl
provider "anthropic" {
  alias           = "research"
  organization_id = var.research_organization_id
  profile         = "research"
}

module "research" {
  source    = "./modules/research"
  providers = { anthropic = anthropic.research }
}
```